**How does Claude Fable 5.1's writing differ from Claude Fable 5's?**

*We moved our report generator from Claude Fable 5 to Claude Fable 5.1 on the Claude API, and some outputs feel like walls of text. Am I imagining it?*

Probably not. In some cases Claude Fable 5.1 writes more densely than Claude Fable 5 did: its sentences are longer and it breaks paragraphs less often. This doesn't happen in every response. Meanwhile, Claude Fable 5.1 uses few stock phrases and rarely leaves jargon unexplained, so density is the thing to watch for.

A prompt instruction against mannered prose, meaning metaphor and flourish used where a direct statement would do, helps with it. Put it in a user message if you can, or else in the system prompt.